Wen, a data engineer, left Claude Code working toward a finish line for a pipeline cleanup. He came back to find the prompt waiting for him. The last few turns were only Claude replying in text, with no commands run and no files touched, and nothing says the work succeeded or failed.

This is how Claude Code's `/goal` command handles that pattern. A goal has an evaluator, a model that checks the completion condition after each turn. If Claude answers the evaluator several turns in a row without using a tool, Claude Code stops the loop and returns control to the user.

The goal is still set, so Wen doesn't have to enter the condition again. Evaluation resumes after his next prompt. Running `/goal` with no arguments shows the condition and the evaluator's most recent reason, which can help him decide what to write.